**Q: Enterprise plan, no Explore in Claude. Why?**

On Enterprise plans, Explore starts out off. It stays off until an owner turns Explore on in Organization settings, so an owner at your organization needs to enable it there. Team plans work differently: Explore is on by default for them.

Explore is the page in Claude where you find and build on artifacts, such as dashboards and calculators, that coworkers share. As announced in Anthropic's Claude changelog on December 9, 2026, it is in beta for eligible Team and Enterprise plans, on web and desktop.